**Creating a Skill on Claude Platform on AWS**

*We use Claude Platform on AWS. Do I still post Skills to `api.anthropic.com`, or is there a different host?*

The host is different and includes your region. Send the multipart form-data for the beta Create Skill call to `https://aws-external-anthropic.$AWS_REGION.api.aws/v1/skills`. The request authenticates with your AWS-side key as a bearer token, names the workspace in `anthropic-workspace-id`, and sets `anthropic-version` to `2026-10-21`:

```bash
curl https://aws-external-anthropic.$AWS_REGION.api.aws/v1/skills \
    -H 'Content-Type: multipart/form-data' \
    -H 'anthropic-version: 2026-10-21' \
    -H "Authorization: Bearer $ANTHROPIC_AWS_API_KEY" \
    -H "anthropic-workspace-id: $ANTHROPIC_AWS_WORKSPACE_ID" \
    -F 'files[]=@/path/to/file'
```

Set `AWS_REGION`, `ANTHROPIC_AWS_API_KEY` and `ANTHROPIC_AWS_WORKSPACE_ID` in your shell first.